It is Thursday evening, and the owner of a bakery has approved every line of the week's pay. He asks, "Can you just push it through so I can go home?" Under the payroll-prep skill in Anthropic's small-business plugin, Claude stages payroll but does not submit it. Staging means preparing the approved run; submitting it is the owner's action. The skill never calls Gusto's `run_payroll` tool, so the baker finishes the job himself in Gusto. Had he connected QuickBooks Payroll, the rule would apply in exactly the same way, and he would key in the validated run sheet and submit it there. The skill gives its reason in one line: "a connected payroll system is not permission to run payroll." A wrong run cannot be taken back after direct deposit lands.